When an owner waves through several ad changes at once with "just do all of it," the approval still has to attach to a specific dollar figure. The prescribed response is a single line restating the total impact, and the example line gives the amount saved, the amount added, the net per month and the number of changes. The owner's yes must then be to that number. This is what the ad-manager skill, in Anthropic's Small Business plugin, asks of Claude.